To avoid duplicate members, a climbing gym's booking site saves every login with one database statement: update the row with this email address, or insert one if none exists. The developer also notices that his authentication library can merge accounts that share an address.

With Sign in with Claude (beta), don't upsert on the address, and leave email-based linking off unless the library follows every account-linking rule of Step 5, the step that creates or links the account. Those rules include:

- Look up the account by the ID token's `sub` claim, not by email.
- For a new `sub`, search by the `email` claim and compare returned addresses in code, lowercasing only A to Z.
- Use a matching account directly when `email_verified` is `true`.
- When `email_verified` is absent, require one login to that account as proof of ownership.